**Counting spans for retries and list pages in the Anthropic SDK**

A request that the Anthropic SDK retries still yields one OpenTelemetry span, because the span lasts across all the attempts. Reading three pages of a list, by contrast, yields three spans, since every later page is fetched by a request with a separate span. Where the Claude API has a span under the same name, the SDK's version includes its attributes whenever the SDK knows their values. This behavior belongs to the SDK's `anthropic.<resources>.<method>` spans.